**I've been leaving my selfie-style edits at 2K in Nano Banana 2 and saving 4K for jewelry shots. Is that the right split?**

Yes, that matches the QuickDesign skill in the `quickdesign` plugin of anthropics/claude-plugins-community. It says to default to `2K` in Nano Banana 2 for talking-head, selfie and lifestyle edits. It reserves `4K` for one case: the video integrates a product with fine detail, such as engraving, label text or stitching, and pixel fidelity matters in the downstream render by Seedance, the video model that receives the edited frame. A piece of jewelry with an engraving that must survive into the video fits that condition. A shot with no such product detail stays at `2K`.